The organizer of a regional farmers' market has an idea for a map of vendor farms but is unsure whether it is worth building properly. He would like to try it out first and only then make something other people can open. The Mapbox connector's listing in the Claude marketplace suggests a two-step path for this. First, explore the idea on an interactive map inside Claude, which builds the map with live Mapbox data from a description. Then take it to Claude Code and, in the listing's words, "turn it into something you can run, share and launch." He can test the concept in conversation and move to Claude Code once he decides the map should become a real app.